Adding a background image library item or a digital signage image or video to Zoom Rooms does not use a path beginning with `/rooms`. Each kind of file has its own top-level path under `https://api.zoom.us/v2`, with `POST` to add and `PUT` to update. In the Zoom Rooms Content endpoints listed by the partner-built Zoom plugin in anthropics/knowledge-work-plugins, backgrounds go to `/zrbackground/files` and signage media go to `/zrdigitalsignage/files`.

```
POST, PUT   https://api.zoom.us/v2/zrbackground/files
POST, PUT   https://api.zoom.us/v2/zrdigitalsignage/files
```